**`.claude/` and `~/.claude/` in the Claude Agent SDK**

The project's `.claude/` directory and the `~/.claude/` directory are the two places from which the Claude Agent SDK loads skills, commands, and memory. Loading is automatic. The behavior matches Claude Code, which draws on the same two locations, and it is one of the Claude Code capabilities available in the Python and TypeScript library.